Policy staff keep copying text from their browsers into Claude Desktop because they want answers based on current public information. Their administrator starts looking for an add-on to obtain.

Claude for Government has web search built in, so no separate connector is needed. The administrator enables the **Web search** card on the Config page and, before search is enabled, must acknowledge a disclosure covering its data flow.

That flow has one notable step. Anthropic operates web search inside the Claude for Government FedRAMP High boundary, but the search provider's API is the one case where traffic egresses that boundary. Anthropic has a zero-data-retention agreement with the search provider. By default, users also approve each query before it is sent. This search path is specific to Claude for Government and differs from how other Claude Desktop deployments configure web search.